A company producing market-sizing reports moved from one agent to a lead that can call in helpers. Reports sped up, and the developer wonders how much more a nudge about speed would gain.

Anthropic measured this on DRACO, a deep research benchmark, with Claude Opus 5.5 at `medium` effort on the Claude API. With no time prompts, the team already needed about half the single agent's time on the typical task, and it scored 3.3 points lower. The lead rarely started helpers in those runs.

Showing the team elapsed time brought a further gain. The "Time matters here" sentence ends the task and each helper's brief, and a shared clock like `[elapsed 252s]` is added before every request. The team then took 17% less time at 20% lower cost on the typical task, and scored 1.6 points lower than the team without those changes.